Connector permissions in Anthropic's sales plugin are set on the connector itself. Each tool that a connector offers has one of three settings: allow, ask or block. According to the plugin's CONNECTORS.md, "The skills never go beyond those settings." The same file points to the plugin's README for recommended settings for scheduled runs.